A hotel chain's concierge agent answers guests through lobby kiosks, and the developer wants queued work picked up sooner. Servers have spare capacity, so the question is how frequently they check for something to do.

With `store.backend: postgres`, a self-hosted Claude Managed Agents server that has a free turn slot looks in the database for waiting work at a regular interval. `scheduler.claim_poll_interval` controls that interval. It defaults to `1s`, the lowest accepted value is `50ms`, and the environment variable is `CMA_SCHEDULER__CLAIM_POLL_INTERVAL`. The setting is for the `postgres` store only.

The developer might try `250ms`, which means four checks per second in place of one. On Docker Compose, the value goes in `compose.config.yaml`, followed by a restart and a health check:

```bash
docker compose restart cma-server
docker compose ps cma-server
```

The second command should show `healthy`, because the restart succeeds even if the server can't start.